Finding a secret and putting it to use without revealing the password is one of the tasks that a plugin in the Claude marketplace says it supports. The statement comes from the plugin's own listing, which places it alongside SQL reporting and the management of folders, users, groups, roles and access requests. The plugin connects Claude users to the Delinea Platform and to Secret Server, and its name is Delinea Secret Server.